The docx skill of the resume-generator demo in anthropics/claude-agent-sdk-demos tells Claude to implement tracked changes in batches. A batch holds 3-10 related changes, and all changes in one batch go into a single script. The skill gives three reasons for this arrangement: a smaller batch makes debugging easier because errors are simpler to isolate, batching allows incremental progress through the document, and a batch size of 3-10 changes keeps the work efficient.